**Code execution pricing when web tools are present**

Code execution tool calls on the Claude API cost nothing extra in a request that includes `web_search_20260209` or `web_fetch_20260209`, or a later version of either web tool. Standard input and output token costs still apply. The waiver covers the code execution behind dynamic filtering, which trims web results before they reach the context window, as well as code Claude runs directly. Requests without one of those tool versions fall under standard code execution pricing.